# Preflight Checklist: Before Starting an MCP Session in Claude Managed Agents

Run through these checks before creating a session whose agent uses tools from a remote MCP server. The calls are cURL against the Managed Agents beta, with these headers:

```bash
HEADERS=(
  -H "Content-Type: application/json"
  -H "x-api-key: $ANTHROPIC_API_KEY"
  -H "anthropic-version: 2026-10-21"
  -H "anthropic-beta: managed-agents-2026-04-01"
)
```

**1. The agent exists.** A session needs an agent created beforehand. A bodiless `GET` lists the agents you have:

```bash
curl https://api.anthropic.com/v1/agents "${HEADERS[@]}"
```

If yours is missing, create it with a `POST` and a JSON body to that same URL.

**2. The server is declared on the agent.** The `mcp_servers` array needs an entry of type `url`:

```json
{ "type": "url", "name": "my-tools", "url": "https://my-mcp-server.example.com/sse" }
```

**3. The `tools` array points at it.** An `mcp_toolset` entry finds its server by name, so its `mcp_server_name` has the same value as the `name` from check 2:

```json
{ "type": "mcp_toolset", "mcp_server_name": "my-tools" }
```

**4. The vault matches the URL.** A vault is where MCP credentials are stored. Confirm that the one you plan to attach has credentials for `https://my-mcp-server.example.com/sse`, the URL that the agent declares.

**5. The session body is complete.** With the agent in place, the second step is a request with four fields:

```bash
curl -X POST https://api.anthropic.com/v1/sessions \
  "${HEADERS[@]}" \
  -d '{
    "agent": "agent_abc123",
    "environment_id": "env_abc123",
    "async_tools": { "type": "enabled" },
    "vault_ids": ["vlt_abc123"]
  }'
```

The server's name and URL are left out of this body, since checks 2 and 3 already put them on the agent.